**Migration plan: moving Claude Managed Agents definitions out of application code**

This plan suits an application whose request handler calls the SDK's `agents.create()` before every session. In Claude Managed Agents, an agent is the stored configuration (model, system prompt, tools), an environment is the template for provisioning the container where tools execute, and a session is one stateful interaction with an agent.

1. **Find the repeated calls.** Search for `agents.create()` in any function that executes per request, per script run or per cron tick. Each execution leaves another orphaned agent object behind and makes the caller wait for a create call.
2. **Sort the agents by who maintains them.** If a person edits the prompt or tool list, the definition belongs in a file. If your software has to provision the agent programmatically, `agents.create()` stays, since it is the in-code equivalent of the file workflow, but it moves into one-time setup and the returned ID gets persisted.
3. **Put the human-maintained definitions under version control.** Do the same for environments. Both change relatively seldom, and files are the recommended way to manage them.
4. **Sync the files with `ant apply`.** This command of the `ant` CLI can be run by hand at first and from CI once the team wants it automated.
5. **Leave sessions in the application.** They are dynamic, so the SDK continues to drive them.

After the migration, the work is divided along two planes. The control plane, meaning agents and environments, is handled with the `ant` CLI. The data plane, meaning sessions, is handled by application code through the SDK, and the handler does nothing with agents except read a stored ID.